Interpreting the financial model in prose takes five report sections under Anthropic's initiating-coverage skill, written in a set sequence. Financial Analysis comes first at 1,200-1,800 words. Projection Assumptions follows as the longest, at 2,000-3,000 words, and Scenario Analysis is third at 1,500-2,000. Growth Drivers and then Valuation Methodology close the sequence at 800-1,200 words apiece. This order and these lengths are set by Step 3 of Task 5, Report Assembly, in the equity-research plugin of the anthropics/financial-services repository.